An IT director asks Marcus for a monthly spreadsheet showing how much text the company sends to Claude, how much comes back, how much is served from cache, and how often Claude searches the web. The company is on a Claude Enterprise plan, and its existing export uses the legacy endpoint `GET /v1/organizations/analytics/usage_report` with a `read:analytics` API key.

Every result row already has the columns he needs:

- `uncached_input_tokens`: uncached input tokens processed
- `cache_creation`: input tokens for cache creation
- `cache_read_input_tokens`: input tokens read from the cache
- `output_tokens`: output tokens generated
- `requests`: API requests in the row's scope
- `server_tool_use.web_search_requests`: web search requests made

Input is split across three fields, so Marcus gives each its own column. A new integration should use `GET /v1/organizations/analytics/usage` in the Usage and Cost Analytics API.